# Troubleshooting: sarcastic tweets are labeled "Positive"

**Symptom.** Your prompt for Claude wraps a tweet in `<input_tweet>` tags and asks for "Positive" or "Negative". Plain tweets come back with the right label, but sarcastic ones are marked as positive.

**Cause.** Sarcasm puts favorable words on an unfavorable opinion. Take "Yeah, sure, that was the best movie I've seen since 'Plan 9 from Outer Space'". The phrase "best movie" reads as approval, but the comparison is to a famously bad film, and the real sentiment is negative. Such a tweet is an edge case, also called a corner case: an input that departs from the ordinary pattern and is easy to misclassify.

**Fix.** Add examples, meaning sample inputs paired with the answers you want. A prompt with several such pairs is a multi-shot prompt, and edge cases are where multi-shot prompting is most useful. For this failure, write a short warning and follow it with a pair that illustrates it:

```
Be especially careful with tweets that contain sarcasm.
For example:
<sample_input>
Oh yeah, I really needed a flight delay tonight! Excellent!
</sample_input>
<ideal_output>
Negative
</ideal_output>
```

The warning names the danger, and the pair gives Claude a clear pattern for recognizing sarcastic content.

**Formatting check.** Keep the XML tags. The example's input belongs in `<sample_input>` and its answer in `<ideal_output>`, so that the structure of the example is clear.

**Other misclassified inputs.** The same remedy applies beyond sarcasm. When choosing which examples to include, concentrate on the inputs that Claude might struggle with, since those are the cases where a demonstration helps most.